A federation rule that admits a Google Cloud workload to the Claude API through Workload Identity Federation should carry a `claims.sub` value such as `104892101234567890123`. That long number is the Google service account's unique ID, which differs from its readable email address. To look it up from the email, ask the gcloud CLI to describe the account and output only the `uniqueId` field, substituting your own account's address:

```bash
gcloud iam service-accounts describe \
  inference-worker@my-project.iam.gserviceaccount.com \
  --format='value(uniqueId)'
```